Collect the egress address of every cluster, host, or forward proxy in your Claude Enterprise MCP tunnel deployment, then hand the list to an Owner or Primary Owner to add. This task exists only for organizations that have a Claude IP allowlist. The reason is its scope: that allowlist governs both kinds of tunnel token, the setup token and the connect token.